The Activity Feed in Anthropic's Compliance API treats three time periods differently when the API is turned off and later on again. Events from before the switch-off are not deleted. Activity during the off period is not recorded and can't be recovered later. From the moment the API is enabled again, recording resumes and new events are added.